**Q: When a line falls badly behind, the Claude for Manufacturing morning report re-plans the whole day's schedule and pushes the changes through, right?**

No, on both counts. For each significant exception, the `daily-production-report` skill in the Claude for Manufacturing plugin drafts a single, specific move, either a reschedule or a changeover, and traces its consequences. It never produces a re-optimised day. The move is also only drafted. The skill's quick start describes this step as "One traced reschedule move per significant exception, drafted not applied", so the proposal appears in the report without the schedule being changed.